A bot in Zoom Team Chat needs a token, a way to post, and a way to receive interactive events. Interactive events are handled by adding a webhook endpoint. The token comes from `https://zoom.us/oauth/token`, requested with `grant_type=client_credentials`. Posting uses this call:

```
POST /v2/im/chat/messages
```

These pieces make up Step 3B, the bot type on the Chatbot API, in the Team Chat get-started guide of the Zoom plugin for Claude, published in Anthropic's knowledge-work-plugins repository.